An engineering director noticed that one monorepo with constant pull requests consumed most of the month's automated review budget by the second week. Smaller teams got little of it, and she was watching the numbers in a spreadsheet to ration it.

Code Review's admin settings offer a direct control. As part of Claude Code 2.1.354 on December 21, 2026, they gained optional monthly spend limits per repository, meant to keep a busy repository from using up the budget.

The limits can be applied in two ways. An admin can set a default that applies to each repository, or set a limit for just one. Since her trouble comes from a single source, the director puts a monthly limit on the monorepo alone. An organization with many similarly active repositories could set the default instead.